**How long can the frontmatter text in a top-level skill file be before a plugin upload trims it?**

Two cutoffs apply in the Claude Enterprise Plugins API, and only when the top-level `SKILL.md` declares plugin components under a manifest key such as `mcpServers` or `commands`, which is what makes it contribute to the manifest. Its frontmatter `name` becomes the manifest's `displayName`, keeping the first 64 characters. A `description` that the manifest takes from that file keeps the first 500.

To control the wording exactly, set the values in `.claude-plugin/plugin.json`, which wins wherever both files set one. There, `displayName` must be at most 64 characters and `description` at most 500.